**Adding text at a line number with the beta Messages API memory tool**

The lowest line number accepted when inserting text through the memory tool of the Claude Platform's beta Messages API is 1. That number is supplied as `insert_line`, which marks where the text should go. The text itself is `insert_text`, and the target file is `path`. These three fields, with `command` set to `"insert"`, form `BetaMemoryTool20250818InsertCommand`.

```
command: "insert"
insert_line: number (minimum: 1)
insert_text: string
path: string
```